**Why are all the Postgres session store tests skipped?**

*In the Claude Agent SDK for Python repo, the S3 and Redis example store tests ran fine on my laptop with nothing else running, but the Postgres ones all skip. Which mock library did I forget to install?*

There isn't one to install. The S3 unit tests mock their backend in-process with `moto` and the Redis ones with `fakeredis`, but Postgres has no comparable in-process mock. The tests for the Postgres reference adapter, `PostgresSessionStore`, therefore run live-only against a real Postgres server. They skip automatically unless the `SESSION_STORE_POSTGRES_URL` environment variable is set. Point that variable at a running server and run `tests/test_example_postgres_session_store.py` again.